**Q: I assumed that when I rate a response in Claude for Work, Anthropic's staff use it with my account attached and match it up with my chat history. Is that how it works?**

No, on both points. For its commercial products, such as Claude for Work, Anthropic de-links thumbs up/down feedback from your user and customer IDs before Anthropic uses it. De-linking means that the connection between the feedback and those identifiers is removed.

Anthropic also does not combine your feedback with your other conversations with Claude. The conversation that you rated is a different matter: Anthropic stores that entire related conversation in its secured back-end for up to 5 years, including its content, custom styles, conversation preferences and model settings.